Running an agent in a sandbox the customer controls and connecting it to private Model Context Protocol (MCP) servers were the two needs Anthropic addressed in its announcements at Code w/ Claude London 2026. The first came as self-hosted sandboxes, a public beta, and the second as MCP tunnels, a research preview. Both were new Claude Platform capabilities for Claude Managed Agents.